**Why `max_tokens` is a poor way to save money on the Claude API**

Every Claude API request can cap the length of the response with the `max_tokens` parameter, and it is tempting to treat that cap as a spending dial. It works as a backstop instead. The model never sees the value, so it cannot plan a shorter answer to fit. When generation reaches the cap, the response is cut off mid-thought and comes back with `stop_reason: "max_tokens"`.

The right unit for judging API spend is cost per completed task, and by that measure a low cap does not help. In Anthropic's coding runs, a tight cap cut off a large share of attempts, and few of those attempts were solved. Each capped attempt cost less, but the capped runs bought proportionally fewer solves, so the cost per solved task did not improve.

A safer configuration for agentic work, where Claude carries out a multi-step task with tools, sets `max_tokens` to 64,000. That figure is also the published starting point at `xhigh` or `max` effort. Where a single cut-off attempt is costly, the cap can go as high as the model's maximum output. Responses that large should be streamed. Before fixing the number, check the target model's section of the Effort documentation, because a `max_tokens` value recommended there replaces the 64,000.

Code that calls the API also needs a policy for truncation. A response that ends with `stop_reason: "max_tokens"` counts as a failed attempt, and it should not be retried at the same cap.